# Worked Example: A Restaurant Advertises Its MCP Servers

Restaurant A relies on two outside platforms for services powered by the Model Context Protocol (MCP). Restaurant Reservations SaaS provides bookings, and Jobs SaaS provides job listings for prospective job seekers. This scenario comes from SEP-2127, the proposal created on 2026-01-21 that introduced MCP Server Cards, which are metadata documents that describe an MCP server before a client connects.

**The platforms publish the cards.** Each platform exposes one Server Card per entity that it hosts. Restaurant Reservations SaaS has a card for Restaurant A, another for Restaurant B, and so on. Jobs SaaS has one for Restaurant A, one for Coffee Shop B, and so on. A card can be hosted at any unreserved URI, and this location is reserved as the recommended one:

```
<streamable-http-url>/server-card
```

**The restaurant publishes the catalog.** Restaurant A advertises its two relevant cards in an AI Catalog at this address:

```
restaurant-a.com/.well-known/ai-catalog.json
```

The AI Catalog is a decentralized, protocol-agnostic mechanism for identifying AI artifacts, and each entry can either link to a Server Card or embed it.

**The work is divided.** Domain-level discovery belongs to the catalog, which shows what Restaurant A offers. MCP-specific identity and connection details belong to each card, which gives a client what it needs to connect and begin MCP operations. As long as catalog entries can identify cards that are hosted and maintained elsewhere, Server Cards can be developed independently of the AI Catalog.

The canonical discovery path and the relationship between cards and the catalog are specified in the `modelcontextprotocol/experimental-ext-server-card` GitHub repository.